Claude Code is described as Anthropic's first AI agent on the company's page for the on-demand webinar "Claude Code Live: Origin story, live demos, & best practices." The description appears in the page's invitation, which reads: "Join the creators of Claude Code for a behind-the-scenes look at Anthropic's first AI agent." The same page presents the webinar as a technical session about how Claude Code was developed and how to use it in real codebases.